**Decision guide: setup code and cell output in an Anthropic Cookbook**

An author preparing a notebook for the anthropics/claude-cookbooks repository faces small recurring choices. The repository's cookbook-audit skill, used to review notebooks against a rubric, settles them as follows.

**If a cell runs pip install,** suppress the logs with `%%capture`. This rule always applies.

**If a cell prints verbose debug statements,** remove that output the same way.

**If a cell produces a lengthy stack trace,** remove it unless the cell is demonstrating error handling.

**If a cell returns an API response that demonstrates functionality, or shows successful execution,** leave the output visible.

**If the notebook needs an API key,** list it with a link under Required Tools, beside the Python version. The Prerequisites & Setup section also covers Required Knowledge, Recommended optional background, and a step-by-step Setup with explanations. That Setup uses `dotenv.load_dotenv()` instead of `os.environ` and defines the model name as a constant at the top:

```python
import dotenv

dotenv.load_dotenv()
MODEL = "claude-sonnet-5-5"
```

**If a comment seems necessary,** have it explain why and not what, and use meaningful variable names. Explanatory text goes before every code block, and an account of what was learned goes after the code runs.

**If more error handling seems tempting,** note that excessive error handling is not required. Cookbooks showcase use cases and capabilities and are not production-ready code.

**If a technique only works for the current model generation,** leave it out. The skill says cookbooks do not teach such "hacks" and do not over-promise and under-deliver.